A platform engineer named Ravi runs Claude Code for his company through Bedrock. One of the company's tool servers offers ready-made skills, and developers ask why those skills never show up for them.

Claude Code 2.1.347 added skills from MCP servers, the servers that connect tools to Claude Code, as a beta on Bedrock, Vertex, Foundry and other clouds. Two conditions apply. An admin must set `disableDirectMcpSkills` to `false` in managed settings. And the skills are not available in `claude -p`.

Ravi has admin control, so he sets `disableDirectMcpSkills` to `false` in the company's managed settings. He also tells the team that owns the nightly jobs, which call `claude -p`, that those runs will not get skills from MCP servers even after the change.